A 10x speedup for scientists parsing complex protocols and running their analyses, and a 50-75% acceleration in producing regulatory and compliance documents, are the figures that Anthropic reports in one of its life sciences customer case studies. Both numbers describe AI agents powered by Claude, and the company that built those agents for life sciences organizations is Bluenote.